**A pairing session on the Claude Files API: one PDF, several requests**

Two engineers were reading this Python script, written for SDK 0.124.0 or later.

```python
import anthropic

client = anthropic.Anthropic()

uploaded = client.files.upload(
    file=("contract.pdf", open("contract.pdf", "rb"), "application/pdf"),
)

for question in ["What is the termination clause?", "Summarize the payment schedule."]:
    response = client.messages.create(
        model="claude-opus-5-6",
        max_tokens=16000,
        messages=[{
            "role": "user",
            "content": [
                {"type": "text", "text": question},
                {"type": "document", "source": {"type": "file", "file_id": uploaded.id}},
            ],
        }],
    )

client.files.delete(uploaded.id)
```

**Mina:** The upload sits above the loop. Doesn't every request need its own?

**Teo:** No. Each question gets a separate `client.messages.create` call, but they all name the same `uploaded.id`. The script has three stages: upload once, reference the ID, delete at the end.

**Mina:** Does that make the later questions free of the PDF's cost?

**Teo:** Upload and delete are free operations, but file content used in messages is billed as input tokens.

**Mina:** I have seen document blocks with `title` and `citations`. Is this one incomplete?

**Teo:** Those two are optional. With `type` and `source`, the block is already valid.

**Mina:** Before the delete, I could call `client.files.download(uploaded.id)` and save a backup.

**Teo:** That won't work for this file, because we uploaded it. Downloads are limited to files that the code execution tool or skills created. Keep the local `contract.pdf` if you want it later.

**Mina:** There is no beta header either.

**Teo:** The Files API is out of beta, so `client.files` needs none. Just remember that it isn't available on Amazon Bedrock or Google Vertex AI.